**Are `created_by` and `directory_connector` just ID strings in the Get Connector response?**

They are nested objects. In the example response of the Claude API's Get Connector endpoint (`GET /v1/organizations/connectors/{connector_id}`, a beta for Claude Enterprise organizations), `created_by` and `updated_by` have `"type": "user_actor"` plus `email_address`, `name` and `user_id`. The `directory_connector` object has `"type": "directory_connector"` along with `id`, `description`, `directory_url`, `name` and `url`:

```json
"created_by": {
  "email_address": "email_address",
  "name": "name",
  "type": "user_actor",
  "user_id": "user_id"
},
"directory_connector": {
  "id": "id",
  "description": "description",
  "directory_url": "directory_url",
  "name": "name",
  "type": "directory_connector",
  "url": "url"
}
```

A connector's `installation_source` is `directory` exactly when `directory_connector` is set.